**Deactivating a key and marking it with a new label**

An administrator cleaning up credentials may want an unused Anthropic API key switched off and also renamed so colleagues can tell it is retired. Deactivation is expressed as a status value, `"inactive"`, and the new label is a `name` string. Both travel as keyword arguments, alongside the key's ID, on the Claude Admin API's Python method `client.beta.organization.api_keys.update`.

```python
key_id = "apikey_..."
client.beta.organization.api_keys.update(key_id, status="inactive", name="Retired batch key")
```